**Read-result check fails to compile after upgrading the TypeScript Agent SDK**

A compile error in code that inspects `Read` tool results after a move to Agent SDK v0.3.317 can come from a removed union member. Before fixing it, work out which Claude Code versions produced the results being handled, counting saved ones. With nothing older than v2.1.317, the check can simply go. With older results in the mix, keep handling the case by declaring the type locally and casting `tool_use_result`. The member that `FileReadOutput` lost is `"file_unchanged"`.

```typescript
type FileUnchanged = {
  type: "file_unchanged";
  file: { filePath: string };
  source?: "seeded";
};
```